The small-multiples code in the data-visualization skill (Anthropic's Data Analyst plugin), which draws one panel per category, handles four details after creating its grid. It flattens the `axes` when there are several categories and wraps them in a list when there is only one. Colors cycle through `PALETTE_CATEGORICAL`, leftover empty subplots are hidden, and an overall title is set at `y=1.02`.

```python
axes = axes.flatten() if n_cats > 1 else [axes]

for i, cat in enumerate(categories):
    ax = axes[i]
    subset = df[df['category'] == cat]
    ax.plot(subset['date'], subset['value'], color=PALETTE_CATEGORICAL[i % len(PALETTE_CATEGORICAL)])

for j in range(i+1, len(axes)):
    axes[j].set_visible(False)

fig.suptitle('Trends by Category', fontsize=14, fontweight='bold', y=1.02)
```